The tax-season-organizer skill in Anthropic's Small Business plugin computes self-employment (SE) tax in three steps, using 2025 tax-year figures:

```
SE tax base     = net profit × 92.35%
SE tax          = SE tax base × 15.3%
Deductible half = SE tax ÷ 2
```

The 7.65% reduction in the first step accounts for the employer-equivalent deduction. The 15.3% rate is 12.4% Social Security plus 2.9% Medicare, and the Social Security part applies only up to the wage base, USD 176,100 for 2025. The deductible half reduces taxable income.